# The Zoom plugin's Video SDK triage intake

The Zoom plugin is a partner-built Claude plugin in the anthropics/knowledge-work-plugins GitHub repository, made for planning, building and debugging Zoom integrations. Its video-sdk skill includes a reference titled "Video SDK Triage Intake (What to Ask First)", stored at `partner-built/zoom-plugin/skills/video-sdk/references/triage-intake.md`. The reference is meant for the case where someone says "Video SDK isn't working" without giving enough context.

The intake gathers information in five steps. It begins with the platform and UI choice, continues with session basics, then covers auth (the signature/JWT), then places the problem in a symptom bucket, and ends with logs and a minimal repro, meaning a minimal set of steps that reproduces the problem.

The first step has two questions. One asks which platform is in use, and seven answers are listed: `web`, `react-native`, `flutter`, `ios`, `android`, `windows` and `linux`. The other asks how the interface is built. An app uses either the UI Toolkit (`@zoom/videosdk-zoom-ui-toolkit`) or a custom UI that calls the SDK APIs directly.

The fourth step narrows a general complaint to a category. A symptom bucket is one of five groups of problems:

1. The join fails.
2. Video does not render, or the self-view is black.
3. Audio does not start, or the audio route changes.
4. Screen sharing has issues.
5. Performance, latency or freezing is the complaint.

A report that has passed through steps one and four therefore names a platform, a UI approach and a type of failure, for example a `flutter` app with a custom UI whose audio does not start.